**Q: What's the `manifest_error` field in Claude's plugin marketplace validation report for? It's null most of the time when I run checks.**

Null is the normal case. In the report returned by the Claude Plugins API's marketplace validation (Claude Enterprise organizations only), `manifest_error` holds a value only when nothing could be validated. That happens when the repository or archive was unreadable, or when `marketplace.json` is missing, malformed or over a limit.

Its companion, `manifest_error_code`, is a stable identifier for the same failure and is null whenever `manifest_error` is null. One code you could see:

```json
{
  "manifest_error_code": "marketplace_sync_manifest_not_found",
  "valid": false
}
```

That is an excerpt; the full report has more fields.